# From Template to Packaged Skill: The Late Stages of ppt-template-creator

In Anthropic's `anthropics/financial-services` repository, the financial-analysis plugin includes `ppt-template-creator`, which converts a user's PowerPoint template into a reusable skill over seven steps. The first three cover receiving the template, analyzing its layouts, placeholders and dimensions, and initializing the skill with the `skill-creator` skill. The remaining four run as follows.

**Step 4: add the template.** The .pptx is copied to `assets/template.pptx`. A generated skill must always bundle the file in its `assets/` folder.

**Step 5: write SKILL.md.** The file has to be self-contained, embedding every instruction and making no external references. Bracketed blanks in the SKILL.md template are now replaced with results from the analysis. The cover slide example shows three such blanks: the cover layout index passed to `add_slide`, and the `placeholder_format.idx` values that identify the title and subtitle placeholders.

```python
slide = prs.slides.add_slide(prs.slide_layouts[[COVER_IDX]])
for shape in slide.shapes:
    if hasattr(shape, 'placeholder_format'):
        idx = shape.placeholder_format.idx
        if idx == [TITLE_IDX]:
            shape.text = "Company Name"
        elif idx == [SUBTITLE_IDX]:
            shape.text = "Presentation Title | Date"
```

**Step 6: "Create Example Output".** Claude is told to produce a sample presentation, which validates that the freshly generated skill works, and to keep it next to the skill as a reference.

**Step 7: package.** The `skill-creator` skill packages the result into a .skill file.

The finished skill is subject to five PPT-specific rules: the template sits in `assets/`, SKILL.md is self-contained, no bullets are typed manually, existing slides are deleted first, and placeholders are documented by idx.